**I'm new to this and need to convince leadership to fund a cleanup of our old systems. I assumed the Anthropic and Deloitte webinar on code modernization was purely technical, so it wouldn't help me. Is that so?**

No, it goes beyond technical material. "Transform Legacy Systems into Strategic Assets: Code Modernization with AI" includes a topic on the business case for modernization, which it approaches by quantifying the cost of technical debt on developer productivity. The on-demand webinar from Anthropic and Deloitte also offers implementation guidance on building a phased approach, one that begins with a pilot and extends to enterprise-wide transformation. Those two topics address why to modernize and how to stage the work, and they appear alongside the modernization strategies and technical demonstrations.